A user of Anthropic's ip-legal plugin who shares a portfolio export during setup gets the extracted registrations written to `~/.claude/plugins/config/claude-for-legal/ip-legal/portfolio.yaml`. In the same directory, the practice profile describing how the user runs their IP work is saved as `~/.claude/plugins/config/claude-for-legal/ip-legal/CLAUDE.md`, and its structure is taken from the template at `${CLAUDE_PLUGIN_ROOT}/CLAUDE.md`. Both files are produced by the plugin's cold-start-interview skill, in the claude-for-legal GitHub repository.